**Which value tells the Claude API that a request belongs to one of my customers?**

*I assumed I'd pass our internal customer number, like `cust-8f2a1c`, in a header.*

Your own customer ID is the wrong value. Send the `uprof_` ID of that customer's user profile, the opaque ID returned by `POST /v1/user_profiles`, in the `anthropic-user-profile-id` header:

```text
anthropic-user-profile-id: uprof_011CZkZCu8hGbp5mYRQgUmz9
```

Include it on every request you make for that end customer. When a request carries no ID, it isn't attributed to any end customer. When the ID is malformed or unrecognized, the Claude API rejects the request with a `400`.